`tool_use_id` and `agent_id` are two identifier fields of `ToolPermissionContext`, the object that the Python Agent SDK hands to tool permission callbacks.

```python
tool_use_id: str | None = None
agent_id: str | None = None
```

`tool_use_id` identifies the specific tool call that the permission prompt is for. Although its type allows `None`, it is always populated when delivered to the `can_use_tool` callback. `agent_id` holds the subagent's ID when the call originates from a subagent, and it is `None` for the main agent.